**Three small style rules in anthropic-sdk-rust**

The anthropic-sdk-rust style notes, kept in the CLAUDE.md file of Anthropic's Rust SDK, include three short rules for contributors. Examples use `?`, not `unwrap`. A value that comes from a known set is an enum, not a string that code compares. A message is written at the place where it is printed or returned, not in a `const`.